**A Claude Code sign-in that isn't saved**

A developer who tries to sign in to their organization from Claude Code may see `You chose an organization that is managed in Anthropic's Enterprise Admin Console` and find that the sign-in wasn't kept. This is what happens until an administrator enables sign-in in the Enterprise Admin Console, because the setting starts out disabled. The control to look at is the **Allow sign-in from Claude Code in terminals and IDEs** switch. Claude Desktop behaves the same whether that switch is on or off.